**Should `session.error` abort my loop?**

*I've always treated error events as fatal. Same for sessions on a self-hosted Claude Managed Agents server?*

Treat this one as something to report while you continue reading. The server can retry a model call that failed and still complete the turn, so exiting early could cost you the reply.

Print `event.error.message`, with a fallback for when `event.error` is missing. In Python, where `stream` comes from `client.beta.sessions.events.stream(session_id)`:

```python
for event in stream:
    match event.type:
        case "session.error":
            error_message = event.error.message if event.error else "unknown"
            print(f"\n[Error: {error_message}]")
        case "session.status_idle":
            if event.stop_reason.type != "requires_action":
                break
        case "session.status_terminated":
            break
```

The error branch has no `break`. Only the two status events end the loop.